A woman who runs marketing for a small chain of bakeries wants to advertise to people listening to music on Spotify. She would rather describe what she wants in ordinary sentences than write API requests herself.

The Spotify Ads API plugin fits her case. It is listed in the Claude plugin marketplace at claude.com/marketplace/plugins/spotify-ads-api. The plugin manages Spotify ad campaigns, audiences, measurement, account access, assets and reporting with natural language and OAuth, which it uses for authorization.

According to the listing, the work happens through conversation. She can create campaigns, ad sets and ads by talking with Claude. She can also pull reports that way, and OAuth is handled in the conversation as well.